Oren writes alerting rules for a fintech security team. He wants a notification whenever someone turns off the address restrictions on the company's Claude organization, but his first rule fires on every small edit to a range.

The fix is to check one field. In the Compliance API feed at `GET /v1/compliance/activities`, the `org_ip_restriction_updated` activity has an optional boolean, `ip_allowlist_enabled`. It states whether the organization's IP allowlist is on (true) or off (false) after the change.

```
GET /v1/compliance/activities?activity_types[]=org_ip_restriction_updated
```

Oren's rule should fire only when the field is present and equals false. The field is absent when the change did not turn the allowlist on or off, so an update that only edits a range omits it. It is also absent for activities recorded before the field was added.